# Two Spring AI examples of MCP servers in Java

A Model Context Protocol (MCP) server can offer three main kinds of capability. Tools are functions that an LLM calls with user approval. Resources are file-like data, such as API responses or file contents, that clients read. Prompts are pre-written templates for specific tasks. The spring-projects/spring-ai-examples repository contains two Java weather servers that illustrate these ideas over different transports.

The first, `starter-stdio-server`, communicates over STDIO and concentrates on tools. It uses protocol version 2025-11-25, which means clients supporting only 2026-07-28 cannot connect. Its weather logic sits in a `WeatherService` whose methods carry the Spring AI `@Tool` annotation. The `@SpringBootApplication` class, `McpServerApplication`, declares a bean that links the service to the server:

```java
@Bean
public ToolCallbackProvider weatherTools(WeatherService weatherService) {
	return MethodToolCallbackProvider.builder().toolObjects(weatherService).build();
}
```

The job of `MethodToolCallbackProvider` is conversion: annotated methods go in, and actionable callbacks for the MCP server come out.

The second example, `starter-webflux-server`, is HTTP-based and built on the WebFlux starter. It covers all three capabilities, showing how Tools, Resources and Prompts are defined and registered with the help of Spring Boot's auto-configuration. Serving it over Streamable HTTP takes one property:

```properties
spring.ai.mcp.server.protocol=STREAMABLE
```

The transport also changes the rules for logging. A STDIO server must never call `System.out.println()` or `System.out.print()`, because output on stdout corrupts the JSON-RPC messages and breaks the server. An HTTP-based server can log to standard output, since doing so does not interfere with HTTP responses.